An application that already has its own retry logic may want the Anthropic Python SDK to add none. Left alone, the SDK retries a Claude API request that hits a connection error, a 408, a 409, a 429 or a status of 500 or more, using exponential backoff. To stop that, on the client or for one call through `with_options()`, the setting is `max_retries=0`.

```python
client.with_options(max_retries=0).messages.create(
    model="claude-opus-5-6",
    max_tokens=1024,
    messages=[{"role": "user", "content": "Hello"}],
)
```